A construction-estimating app has an agent assemble cost workbooks against a long list of standards. The developer notices that difficult jobs stop after three rounds of review with some standards still unmet, and she wants to allow more rounds for those jobs.

She is running outcomes in Claude Managed Agents (beta), where the agent revises its artifact using feedback from a grader until it succeeds or runs out of iterations. The limit comes from `max_iterations` on the `user.define_outcome` event. The field is optional. When it is left out, the default is 3, which explains what she saw. The largest value allowed is 20.

To give a hard estimate up to ten iterations, she sets the field explicitly:

```json
{
  "type": "user.define_outcome",
  "description": "Build a cost estimate workbook in .xlsx",
  "rubric": { "type": "file", "file_id": "file_01..." },
  "max_iterations": 10
}
```